Occasionally a museum's exhibit-catalog generator gets a `timeout_error` from the Claude API on its biggest jobs. The network is fine; the request simply ran until it reached the server's time limit. The developer's handler treats it like any other failure.

Resumable Messages, a beta feature of the Claude API, changes how such a request ends. It has to be enabled, and it is meant for requests that can reach the server's time limit. Once it is on, a request that reaches the limit finishes with a 200 response whose `stop_reason` is `"server_timeout"`, rather than with a `timeout_error`.

The generator's code then checks `stop_reason` on successful responses, since a 200 can now mean the time limit was hit. Some exceptions apply, so the handler for `timeout_error` stays in place.